The audience value of a Claude Tag gateway is the gateway's public address. It consists of `https://` plus the host name in lowercase, on the standard port, with no path, query string or trailing slash, as in this example:

```
https://gateway.example.com
```

Every Claude Tag identity token sent to the gateway carries exactly this value in its `aud` claim. In the `anthropics/claude-tag-wif-gateway-sample` gateway, it goes in `config.yaml` under `audience`.